A journalist who covers developer tools is compiling a timeline of Anthropic's 2026 releases and wants the date and purpose of the one that checks code changes for bugs before they ship. That release is Code Review, a Claude Code feature that Anthropic introduced on March 9, 2026. It works on pull requests (PRs), the proposed code changes that teammates examine before merging. On every PR, Code Review dispatches a team of agents whose job is to find bugs, verify them and rank them before they reach production. For her one-line summary, the journalist can use Anthropic's own description: the feature is "built for depth, not speed," aimed at catching the bugs that a quick skim of a change tends to miss.